**Briefing: costs, consequences and limits of the Sent connector for Claude**

Sent is a Claude marketplace connector for customer messages on SMS, WhatsApp and RCS. Several of its actions cost money or affect live recipients and phone numbers, and its listing sets out the following points.

**Messages are real.** Anything sent through the connector goes to real recipients. A template message can be addressed to one person or to many, on a channel the user selects or on one that smart routing selects. Scheduling extends up to 30 days ahead. Recipients who have opted out are blocked automatically.

**Lookups are paid.** The phone number lookup, exposed as `numbers.lookup`, reports a number's validity, carrier, line type, country, VoIP status and porting details. Every lookup is paid.

**Creating a Sender Profile can carry fees.** Sender Profiles are an organization's profiles in Sent. The listing warns that creating one can claim a phone number and incur registration fees.

**Deleting a Sender Profile can affect channels and numbers.** The listing also warns that deletion can disconnect WhatsApp and release the profile's numbers.

**Access is limited by authorization.** The listing states: "Claude can access only the Sent organization and Sender Profile you authorize." The user's authorization therefore determines which organization and which profile the connector's actions can reach.